**Authenticating a Workspace update on Google Cloud (Anthropic managed)**

No `$ANTHROPIC_API_KEY` appears in Anthropic's sample request for updating a Workspace on Google Cloud (Anthropic managed). The bearer value is produced inline by a `gcloud` command when curl runs:

```bash
curl https://claude.googleapis.com/v1/projects/$ANTHROPIC_GOOGLE_CLOUD_PROJECT/locations/global/claudeOrganization/invoke/v1/organizations/workspaces/$WORKSPACE_ID \
    -H 'Content-Type: application/json' \
    -H 'anthropic-version: 2026-10-21' \
    -H "Authorization: Bearer $(gcloud auth application-default print-access-token)" \
    -d '{"display_color": "#6C5BB9"}'
```

What ends up in the `Authorization` header of this Update Workspace call is a Google application-default access token.